Partway through a run, a Claude Managed Agents (beta) session may turn out to need another MCP server or a different tool set, while the shared agent object should stay as it is. Both `mcp_servers` and `tools` can be changed for that one session. The same is not true of `vault_ids`, which attaches at session creation only. The method for the mid-session change is `sessions.update()`.